Systematic evaluation determines whether a Claude support chatbot is ready for production. The process combines quantitative methods with qualitative ones and uses both to assess the chatbot's performance. It should rest on the success criteria that you defined for the solution, because a strong empirical evaluation built on those criteria is what allows you to optimize the prompts. Expect to need it: prompting often takes testing and optimization before it is production ready.